**Who actually builds the Tableau plugin in the Claude marketplace? Is it Anthropic or some third party?**

Tableau itself makes it. The Claude marketplace listing for the Tableau plugin, a connector that can be added to Claude, carries the credit "Made by Tableau." Anthropic is not named as the maker.

Tableau describes the plugin with a one-line tagline: "Helping agents see and understand data." That sentence is Tableau's own description of what the plugin is for. The listing repeats the tagline as its descriptive text and then names the plugin's tools, which include query-datasource, get-workbook and get-view-image.